On a second try at connecting a florist network's order server to claude.ai, the engineer isn't sure whether yesterday's half-finished attempt left an old credential in the cluster.

The "Setup token" option of a Claude Enterprise MCP tunnel covers this. A setup token comes from an Owner and lets the setup component add its certificate authority to the tunnel through the tunnel certificate API, which is in beta. The commands below, for bash or zsh, first delete any earlier `tunnel-setup` Secret, then prompt for the token and pass it through standard input under the key `setup-token`:

```bash
kubectl -n mcp-tunnel delete secret tunnel-setup --ignore-not-found
(
  printf 'Setup token: '; read -rs TOKEN; echo
  [ -n "$TOKEN" ] && printf %s "$TOKEN" |
    kubectl -n mcp-tunnel create secret generic tunnel-setup \
      --from-file=setup-token=/dev/stdin
)
```

Paste the token at the prompt. The line `secret/tunnel-setup created` confirms that it worked. An install with a different name uses that name as the namespace.